# Reading more than the text of a reply in Rust

A developer of a chess coaching tool turned on thinking in her Claude requests and wants a debug log that separates thinking from the final advice. She prints `message.text()` and sees only the advice.

In the Anthropic Rust SDK (beta), `text()` returns the reply's text. A reply is made of content blocks, pieces of different kinds stored in `message.content`. To read anything other than text, loop over the blocks and match on the `ContentBlock` variants:

```rust
let message = client.messages().create(params).await?;
for block in &message.content {
    match block {
        ContentBlock::Thinking(block) => println!("Thinking: {}", block.thinking),
        ContentBlock::Text(block) => println!("{}", block.text),
        _ => {}
    }
}
```

A thinking block exposes its content in the `thinking` field, and a text block in the `text` field. The `_ => {}` arm skips every other kind of block that the log doesn't need.